**Q: We use Claude on Microsoft Foundry. The MCP connector is supported there, so the org-level off switch must be too, yes?**

No. The organization setting **Allow access to the MCP connector**, which lets an admin disable the connector, exists on only three platforms:

- the Claude API
- Claude Platform on AWS
- Claude Models on Google Cloud (Anthropic managed)

The connector itself, which links Messages API requests to remote Model Context Protocol (MCP) servers, is in beta on those three and also on Microsoft Foundry. Foundry therefore has the feature but not this setting. Where the setting is available, an organization admin finds it on the **Capabilities** page of the Claude Console.